`content-type: application/json` is the conditional header on direct HTTP calls to the Claude Enterprise Plugins API: it is added when the request has a JSON body. The two headers that go on each direct call are `x-api-key`, which holds the Enterprise Admin API key, and `anthropic-version: 2026-10-21`. A request with a JSON body therefore carries all three:

```
x-api-key: <Enterprise Admin API key>
anthropic-version: 2026-10-21
content-type: application/json
```

The SDK and the `ant` CLI supply `anthropic-version` on their own, so their callers do not set it.